Not every request in a Claude message batch finishes with a reply or an error. A request can also be canceled, or it can expire. In the Anthropic C# SDK, the code below matches neither of those two cases:

```csharp
if (item.Result.TryPickSucceeded(out var ok)) { /* reply */ }
else if (item.Result.TryPickErrored(out var failed)) { /* error */ }
```

Here `item` is one entry streamed by `ResultsStreaming`. To cover the remaining outcomes, the same `item.Result` property provides `TryPickCanceled` for canceled requests and `TryPickExpired` for expired ones.